# Troubleshooting: `git push` fails with `Permission denied (publickey)` in a Claude Desktop Code session

**Symptom.** A sandboxed command such as `git push` over SSH fails with an error like `Permission denied (publickey)`. The message doesn't name the sandbox, but the sandbox may be hiding the saved login.

**Cause 1: Claude Code settings hide saved logins.** Starting with Claude Desktop 18.57950.2, sandboxed commands can't read saved SSH and cloud logins such as `~/.ssh`, `~/.aws`, and `~/.config/gcloud` in two cases. Inside `~/.ssh`, `known_hosts`, `allowed_signers`, and public keys are excepted.

* Claude Code's own settings turn on the sandbox. They can be the user's, a repository's, or managed settings.
* Claude Code managed settings set `sandbox.failIfUnavailable`, `sandbox.network.allowManagedDomainsOnly`, or `sandbox.filesystem.allowManagedReadPathsOnly` to `true`, or `sandbox.allowUnsandboxedCommands` to `false`.

**Fix 1.** Edit the Claude Code managed settings where the session runs, on the device or on the SSH host. Set `parentSettingsBehavior` to `"merge"`, then add one of two things. Setting `sandbox.credentials.preset` to `"none"` keeps access, and it also opens Claude Code's own sign-in file, `~/.claude/.credentials.json`. Listing paths such as `~/.ssh` in `sandbox.filesystem.allowRead` is the alternative.

**Cause 2: the read block is on.** Where only Claude Desktop's own policy turns on the sandbox, the logins stay readable unless `blockReadsOutsideWorkingDirectories` hides them. That key limits reads outside the working directories, meaning the session's folder and the allowed roots. Among the home-folder files that it hides are `~/.ssh`, stored git credentials, included git configuration files, signing keys, and the target of a symlinked git configuration file.

**Fix 2.** Git operations that need those files keep failing until the user re-opens the paths in their own Claude Code settings. The `"none"` preset doesn't help, because it opens nothing while the block is on.